Google Cloud Run caps WebSocket connections at 60 minutes, according to the README of the Agent Battle event server in Anthropic's anthropics/cwc-workshops repository. The cap matters because each participant's Minecraft bot holds a WebSocket to that server. When a connection is cut, the bot reconnects automatically. If the cutoff lands in the middle of a run, the effect is a few seconds of "bot offline".